One added fact, one new tool or a changed `effort` setting may be everything a Claude-powered app needs to stop failing a group of eval cases. Each of these is a small edit, and each counts as a legitimate round in the hill-climbing loop of changing the app and rerunning a fixed eval. The principle behind this is that changes are judged by their effect rather than by the length of the diff.